**Fallback as the remedy for a wrongly declined request**

Fallback, in the Claude API, means sending a refused request to a different model. It is the fix when Claude declines something benign, which shows up as a response whose `stop_reason` is `refusal`. A developer can arrange it in three ways: turn on server-side fallback, use client-side fallback, or write retry code that detects the refusal and sends the request to a second model. All three rest on the same step, which is changing the model that receives the request.